**Q: I ran `/ship origin/develop` in Claude Code on our Azure DevOps repo, and it said it didn't commit or push. Where's the reason? And once I fix it, can I just type `/ship`?**

The reason is in the same message. On GitLab, Bitbucket, or Azure DevOps, a message that starts `/ship didn't commit or push by itself` or `Nothing pushed:` gives the cause in the words right after that opening. In VS Code and the Desktop app, the opening is `/ship didn't commit or push anything`.

Don't drop the argument on your next try. When you type `/ship` or `/steward` again, include the base branch that you named before:

```
/ship origin/develop
```